**What determines a user's answers and actions when Claude connects to Paycor**

Account and role, permissions, company configuration and enabled services are the Paycor settings that carry over when an HR administrator works with Paycor information from Claude. They apply to two things: the responses that the user receives and the actions that are available to that user. This is how the listing for the Paycor WISE Assistant plugin describes keeping appropriate controls in place.